Oskar shows a banner in his team's agent console when usage limits are hit. The banner was drawn once from the first notice and then went stale while requests kept being turned away. The console consumes the message stream of the Claude Agent SDK for TypeScript, where `rate_limit_event` carries rate-limit state. Version 0.3.260 changed `rate_limit_event` to also re-emit during an exceeded window when 429 responses repeat, about once per 30 seconds per limit window, so stream consumers can refresh stale rate-limit state. Oskar upgrades to 0.3.260 or later and redraws the banner from every `rate_limit_event`, not just the first. Because repeats are now expected, he updates the existing banner in place and avoids sending his teammates a new alert for each one.